The credential store is one of the permission components in Anthropic's guide "Building always-on agents." Always-on agents, which take actions without direct supervision, often need sensitive user credentials like passwords or access tokens to be useful. The recommended pattern is a proxy that sits outside the agent's environment and adds credentials to outgoing requests. The agent sends its requests without credentials, and the proxy injects the real ones before forwarding them.